The earlier version of Claude Security is retired, according to a Claude changelog entry dated November 23, 2026. Anthropic marked the entry as Deprecated and listed it for Enterprise accounts. Retirement has two direct effects for users: they can no longer open the earlier version, and they can no longer start scans in it. Its successor is the latest version of Claude Security, to which most projects in Claude Enterprise organizations have moved automatically.